Decide tool by tool which of your user-defined tools need fine-grained streaming when porting Claude Opus 4.5 or earlier code to Claude Fable 5.2, and turn it on for each of those. Read tool input with a standard JSON parser, such as Python's built-in module:

```python
import json
tool_input = json.loads(raw_input_text)
```

The per-tool setting takes the place of the `fine-grained-tool-streaming-2025-05-14` beta header, which is removed from Messages API requests. Two other beta headers are removed in the same pass: `interleaved-thinking-2025-05-14` and `effort-2025-11-24`.